**When nobody knows a rate during Claude for Manufacturing setup**

An unknown labor, burden, margin or downtime rate is handled with a marked placeholder that states its assumption. The placeholder sits in the rates file alongside confirmed rates, labelled as such, and is listed among the missing items on the gaps list until the true figure turns it into a confirmed rate and removes it from that list. Confirmed rates, for their part, are dated and attributed to whoever supplied them, a name Claude requests if not yet given and is told never to infer. These rules come from Step 10 of the `onboarding` skill.